**Q: What is Zapia, and who makes it?**

Zapia is an AI assistant launched by BrainLogic, a startup that builds GenAI-first (generative AI) products for Latin Americans. It works through popular messaging apps such as WhatsApp, where it holds natural, localized conversations with Latin American consumers. In those chats it helps people discover products, get recommendations, make purchases and receive support. The experience is tailored to each user's specific country and region. Anthropic's customer case study on Zapia describes the assistant as running on Claude on Google Cloud.